**Q: Now that Claude has structured outputs, aren't the old prompting tricks for JSON obsolete? I was about to delete all my notes on them.**

Keep the notes. Structured outputs (`output_config.format` with a JSON schema) is what current Claude models offer when the result must be guaranteed to match a schema, but prompt-based techniques still earn their place in two situations. The first is when you want Claude to reason in free-form text around the JSON. The second is when prompts are all you are working with. Asking for JSON inside named tags and using a stop sequence both work on every Claude model. The one technique to retire for current models is assistant-message prefill: only the legacy Claude Haiku 4.5 accepts it, while Claude Opus 5.5, Claude Sonnet 5.5, Claude Fable 5.1 and Claude Haiku 5.5 return a 400.